**Q: I assumed every Claude Code session has an agent and a project, but some of my session-created events have neither. Is data missing?**

That assumption doesn't hold, because both fields are optional on the `ccr_session_created` activity in the Compliance API feed (GET `/v1/compliance/activities`).

`agent_id`, for example "cagt_01HX...", names the Claude Code agent attached to the session. It is omitted when the session was created without an agent. `claude_project_id`, for example "claude_proj_01HX...", names the Claude project given when the session was created, and it is omitted when none was named at that point.

An event lacking both fields describes a session created with no agent and no named project. Each field is typed as an optional string or null, so your code should handle an absent field as well as a null one.